"Before building with Claude" is the planning stage in Anthropic's customer support agent guide, and it opens with three steps. First, decide whether Claude suits the support workload, using indicators such as repetitive query volume or a 24/7 availability requirement. Second, outline the ideal chat interaction, which helps determine the solution's technical requirements. Third, break that interaction into unique tasks, listing every job Claude should be able to perform.